**Q: I remember drawing participants onto a canvas with `renderVideo()` in the Zoom Video SDK for Web. That's still the way to show video, right?**

No. According to the video-sdk/web skill of the Zoom plugin in Anthropic's knowledge-work-plugins repository, `renderVideo()` is deprecated and `attachVideo()` replaces it. You call `attachVideo()` on `stream`, the media stream obtained from `client.getMediaStream()` after joining, and pass a user ID and a quality level. It returns a VideoPlayer element, which you then append to the DOM yourself. The `VideoQuality` enum is imported from `@zoom/videosdk`.

```javascript
import { VideoQuality } from '@zoom/videosdk';

const videoElement = await stream.attachVideo(userId, VideoQuality.Video_360P);
document.getElementById('video-container').appendChild(videoElement);
```